# How to Audit Configuration in a Broken Zoom Contact Center App

Several checks in "Common Drift and Breaks" come down to confirming settings. That guide belongs to the Contact Center skill of the partner-built Zoom plugin for Claude, found in the GitHub repository anthropics/knowledge-work-plugins. The steps below gather its advice for three symptoms.

**When engagement context is missing**

According to the guide, the app is probably running outside Contact Center context, lacking SDK capabilities in `config`, or working with an incomplete identity/context token path.

1. Confirm the context in which the app is running.
2. Confirm that engagement APIs and events appear among the capabilities.
3. Confirm the app manifest and the feature toggles.

**When Campaign SDK methods throw**

The guide puts one code change ahead of the configuration checks.

1. Add a ready gate, so that method calls wait for `zoomCampaignSdk:ready`.
2. Validate the key, the environment and the script URL.
3. Validate CSP (Content Security Policy) and domain allow lists.

**When the rejoin flow fails**

Likely causes in the guide are a deep link whose scheme or host does not match, an unconfigured rejoin URL or web relay page, and uninitialized app lifecycle hooks or context.

1. Verify the URL and deep link configuration for the platform.
2. Verify the rejoin settings on the admin side.
3. Verify how the rejoin handler is wired.

The settings involved sit in different places: `config` capabilities, the manifest and feature toggles for engagement context; keys, script URLs and allow lists for campaigns; deep link configuration and admin settings for rejoin.